Ski-trip itineraries from a tour operator's bot draw on several server tool calls before the writing starts. When a refusal lands midway, the backup Claude model begins from a blank page, and the tools run and get billed a second time.

Continuing the response with fallback credit avoids both problems. The feature is a Messages API beta, `fallback-credit-2026-07-01`, sent on both requests. Continuation applies when the refusal's `stop_details` shows `fallback_has_prefill_claim` as `true`:

1. Take the refused `content` and leave out tool calls that have no result.
2. After that, trim the trailing whitespace.
3. Add what remains to the end of `messages` as one assistant message.
4. Retry on a permitted fallback model within 5 minutes, passing `fallback_credit_token`.

The fallback model carries on from the cut-off point, and server tools that already ran don't run again.